Two colleagues on a game studio's tools team each left a Claude Code terminal session open during a 90-minute playtest. One came back to a summarized conversation, and the other's was untouched. They want to know what decides it.

Idle compaction in Claude Code, which summarizes a long conversation that has been left alone, depends on both time and size. The conversation must have been idle for about 54 minutes, and it must hold 200K tokens or more. Both sessions passed the time mark, so with default settings the likely difference is size: a conversation under 200K tokens doesn't qualify.

The timing of about 54 minutes places the compaction just ahead of the one-hour prompt cache expiry. Claude Code acts before the cache runs out so that the next message doesn't have to reprocess the whole conversation.